Aisha added a new analytics repository to Claude Code Review on Monday, and by Wednesday Claude had commented after each commit her team pushed. She never picked that frequency and wonders where it came from.

It is the starting value of the **Review runs** setting, which chooses when a repository's pull requests get reviewed. A repository added from the **Add a repository** dialog starts at **After every push**, the option that runs the most reviews. There is one exception: if the repository's GitHub organization is covered as a whole, meaning **Review runs** was set on that organization's row in the **Repositories** table, the new repository takes that row's setting instead.

Aisha, an Owner, can run fewer reviews by opening **Organization settings > Claude Ship**, clicking **Edit** on the repository's row, and selecting **Once after PR creation** or **Manual (@claude review)**.